Someone who wants to know about similar trials, FDA guidance and regulatory pathways for a device or drug, without yet drafting a protocol, can get a formatted .md research summary from Anthropic's protocol skill. The user describes the intervention, the skill carries out the research, and the summary comes back with a choice between moving on to full protocol generation and leaving. In the clinical-trial-protocol-skill from the anthropics/life-sciences repository, this path is called Research Only mode.